With a hackathon starting Friday, Tomás plans to build an agent that grades practice essays for a language school. He has seen the word "beta" next to Claude Managed Agents and has blocked out the week to wait for an approval email.

No such email is needed. Claude Managed Agents, the pre-built agent harness that runs Claude on long tasks, is in beta, yet it can be used with cloud sandboxes or self-hosted sandboxes without applying to join. A cloud sandbox is managed by Anthropic, and a self-hosted sandbox runs on your own infrastructure. One condition applies to both kinds: the organization must not have HIPAA readiness enabled. Tomás also needs credentials and the beta header `managed-agents-2026-04-01` on his requests. Two features, MCP tunnels and dreaming, are a more limited research preview and do require an access request.